`CLAUDE_CODE_WEB_SEARCH_REFILLS_PER_HOUR` sets the rate at which the WebSearch budget of an interactive Claude Code session refills, and a value of 0 turns it off. It comes with a change in Claude Code 2.1.290, which made that budget refill over time at 100 calls per hour. Before that release, the budget ended after 200 calls.

```
CLAUDE_CODE_WEB_SEARCH_REFILLS_PER_HOUR=0
```